**How does `/discord:configure` walk me through locking down my bot?**

The skill, from the Discord plugin for Claude Code, gives Claude a script. Claude reads the allowlist, tells you who is on it, and asks: "Is that everyone who should reach you through this bot?"

If you say yes and the policy is still `pairing` (where people message the bot to get an approval code), Claude is to offer, without waiting to be asked, to run this command so that nobody else can trigger pairing codes:

```
/discord:access policy allowlist
```

If the allowlist is empty and you haven't paired yourself yet, the advice is to send your bot a direct message first to capture your own ID. After that you add anyone else and lock the policy.